**Q: Product managers keep pinging me on Slack with one-line legal questions. Does Anthropic's claude-for-legal repo have anything for quick triage?**

Yes. The product-legal plugin, also called the Product Counsel plugin, in Anthropic's GitHub repository anthropics/claude-for-legal has a skill named `is-this-a-problem`. It gives a fast triage answer to a quick legal question by pattern-matching it against your risk calibration, a table that the plugin builds from your company's past launch reviews. The skill is meant for moments when someone says "is this a problem", "quick question", "can we do X", "do I need legal review for" or "sanity check", or pastes in a product manager's question that needs a same-minute call. Like every output of the plugin, the answer is a draft for attorney review rather than a legal conclusion.